A "lift-and-shift" migration may promise quick wins, yet it only moves existing problems to a new location, and the move carries a cost that is not insubstantial. Discarding decades of refined business logic is no better, since doing so would be both wasteful and risky. The alternative is to keep that logic and carefully change how it lives within the organization's infrastructure. That is the meaning Anthropic gives to code modernization in its guide The Code Modernization Playbook, which makes each of these claims.